**Test server and Console Admin: testing prerequisites**

The test server required for sign-up with Claude from a connector (beta) duplicates both the connector and its authorization server, and the connector's listing doesn't use it. A second prerequisite covers testing and review: a Claude Console Admin who also manages the connector's listing on claude.ai, using the same Claude account.